`claude-haiku-4-5-20251001` and `claude-opus-4-5-20251101` can both return JSON that follows a schema sent with the request, and so can `claude-sonnet-4-6`, `claude-opus-4-6`, `claude-opus-4-7` and `claude-opus-4-8`. A developer running one of these Claude 4-generation models on Claude Platform can therefore classify feedback into schema-defined fields, since these six are the models of that generation that support structured outputs.